Before creating a Claude deployment in Microsoft Foundry, decide which feature matters. Running Claude Opus 5.5 in fast mode means an Azure-hosted deployment of its own, `claude-opus-5-5-fast`. Adjusting effort from a system message (per-message `effort`, beta `mid-conversation-output-config-2026-07-01`) on Claude Opus 5.6, Fable 5.1, Fable 5.2, Mythos 5.1 or Mythos 5.2 means a Hosted on Anthropic deployment. Claude Opus 5, Opus 5.5, Sonnet 5.5, Sonnet 5.6 and Haiku 5.5 get per-message `effort` on Foundry without that hosting limit.